**Blank page, new MCP group charter. What goes at the top?**

The charter template in SEP-2149 (Final, created 2025-01-15) for Model Context Protocol groups opens with Group Type, where you state whether the group is a Working Group (WG) or an Interest Group (IG). Next is the Mission Statement, a summary of 2-3 sentences.

That statement names the problem space and explains why cross-cutting collaboration is needed. A WG adds the concrete deliverables it will produce, while an IG describes the discussions and knowledge-sharing it will facilitate. SEP-2149 gives this IG example: "The Enterprise IG explores the challenges of deploying MCP in enterprise environments, gathering use cases and requirements to inform future specification work."